A contracts manager has two agreements on her desk: one for an employee survey tool and one for the system that takes customer orders. She wonders whether to push both vendors on downtime. According to the saas-msa-review skill in Anthropic's claude-for-legal commercial-legal plugin, uptime and SLA (service level agreement) terms matter only if the business actually depends on the service being up. For a nice-to-have tool such as a survey tool, it tells Claude to skip the check rather than spend negotiating capital.

For the order system, the skill checks the uptime commitment (a percentage or "commercially reasonable efforts"), the measurement period (monthly, quarterly, annual), the remedy (how service credits are calculated, whether capped, whether sole remedy), scheduled maintenance exclusions, and how credit-as-sole-remedy interacts with the liability cap, all against the team's playbook.